**Dev commands for the Claude Code base action?**

The Claude Code base action in anthropics/claude-code-action has five development commands, all run through Bun:

```bash
bun install            # install dependencies
bun run typecheck      # build/type check
bun run format         # format code
bun run format:check   # check formatting
bun test               # run tests
```

Use `bun install` to get the dependencies. The build and type check step is `bun run typecheck`. Formatting has two separate commands: `bun run format` formats the code, while `bun run format:check` checks the formatting. Finally, `bun test` runs the tests. The base action's CLAUDE.md lists all five under its development commands.